**Q: What actually happens between me typing a request into Claude Code and it reporting back?**

Claude Code runs what is called the agentic loop, a repeating cycle of steps aimed at your goal. It begins when you enter a prompt. Claude then gathers the context it needs for the job. Next it takes action, which might mean editing a file or running a command. After acting, it verifies the results and judges whether they achieve what your prompt set out to do. In order, the stages are your prompt, gathering context, taking action and verifying results. The verification stage decides whether the work is finished or whether Claude goes around the cycle again.